Mei, a technical writer, built a Claude Code plugin that enforces her house style and wants a score for how well it works. Her first attempt at testing it ends at once with "No eval cases found".

`claude plugin eval`, available in Claude Code v2.1.269 or later, scores a plugin against cases, each a realistic prompt plus pass/fail graders. It prints this message for one of two reasons. Either no `<case>/prompt.md` or `<case>/case.yaml` exists beneath the eval directory in effect, or the `--case` and `--tag` filters matched no case.

A suite lives in `evals/` inside the plugin, so if Mei already has cases, she should run the command from the plugin root and check any filters she passed. If she has none yet, this command asks about the plugin, proposes cases and graders, tries them, and writes the files:

```bash
claude plugin eval init
```